# Always fetching the newest release of a tool

Wanting users to get fixes automatically, Nadia made her plugin start a helper tool with `npx` and the `@latest` tag. A second server in the plugin starts with `uvx <package>==1.2.3`. The developer portal's validation for the Claude plugin directory blocks both, with **Can’t confirm which code runs** or **Can’t confirm which Python code runs**.

Both commands are package launchers, meaning commands that download a package and run it. `npx`, `bunx`, `pnpm dlx`, `yarn dlx`, `uvx`, `pipx run` and `uv run` all count. Every package a launcher runs must be pinned to an exact version, never a range or `@latest`:

```bash
npx -y <package>@1.2.3
```

Python is stricter: a PyPI version isn't enough, so the code must start with `uv run` from a lockfile. Running npm or PyPI packages is open to organizations with Verified status.